Claude Science, Anthropic's application for the digital steps of research, runs as a local app on macOS and Linux. Anthropic's Claude Science product guide describes it as running next to the lab's data and compute. From the local app it dispatches work to three kinds of destination: SSH (remote machines reached over the secure shell protocol), SLURM (a job scheduler for computing clusters), or cloud compute.